**Q: My sessions get really long. If my Claude Code mod asks the model a side question using the whole conversation, isn't it reprocessing all of that history from scratch each time?**

Mostly not, provided the conversation is still cached. The method for a side question with full history is `$.model.fork({ prompt })`, which sends the current conversation with your mod's prompt at the end. A fork repeats the conversation's last request, so the Claude API serves most of it from the prompt cache, the API feature that stores the start of a request so that later requests beginning the same way can read it back.

Note the condition: this holds only while the conversation remains cached. The call still uses the session's credentials, so it bills to the user's plan, API key, or cloud provider.